**Hi all! My agent in Claude Managed Agents does really simple lookups, and the reasoning feels like overkill. Claude Haiku 5.5 supports `disabled`, so could I just use that there?**

Managed Agents doesn't offer it: thinking is always on in that product and can't be turned off. The setting to reach for is effort, which you lower on the agent's model to get faster or cheaper responses. The `disabled` value you noticed belongs to the Messages API, where `/v1/messages` takes a `thinking` parameter and select models accept a `thinking.type` that turns thinking off. Claude Haiku 5.5 takes `disabled` on the Messages API, at `high` effort or lower.